`/claude-api prompt-audit` has two suggested uses in Anthropic's October 22, 2026 article on folding subagents into the main agent loop. The first is to run the skill on system prompts, looking for rules that were added for an earlier model and now make the agent slower or more rigid. The second belongs to each team's DRI, the person who owns that team's skills, who can run it on the team's own skills and tool descriptions.